Executive alignment is critical for any enterprise transformation, and particularly for adopting AI, according to Anthropic's Enterprise AI Transformation Guide. Leaders must understand AI's opportunities, including the potential for 20-30% gains in productivity, speed to market and revenue, a figure that the guide attributes to PwC. They must also understand the challenges, such as substantial upfront investments, cultural resistance and organizational change barriers. The guide adds that alignment extends beyond initial approval to ongoing support through inevitable implementation challenges.